Yuki manages a small bakery and wants Claude to know what her previous AI assistant knew about her suppliers and menus. She assumes she'll have to invent the wording that gets the old assistant to hand everything over.

Claude's memory import flow supplies it. Once she opens the import, Claude displays the recommended export prompt, which asks the other service to list every memory and learned context in a single code block, along with a text box for the results. Yuki copies the prompt, sends it in her previous AI provider, and pastes the reply into the box before clicking "Add to memory."

She opens the flow from Settings > Your Claude by selecting "Import," on the web or Claude Desktop. Enterprise organizations on the legacy memory experience can't import at present, and imports are still experimental.